A find-and-replace script was the plan for updating a wine-pairing recommender that still calls the deprecated Claude Opus 4 as `claude-opus-4@20250514` on Claude Models on Google Cloud (Google managed). The developer would prefer not to write and debug a throwaway script.

Claude Code can migrate the code to a newer model. With the project open in Claude Code, the developer enters:

```text
/claude-api migrate this project to the latest Claude Opus model
```

Claude Code then carries out the migration. Two platform conditions are worth checking before the new code runs. Regional endpoints serve only Claude Sonnet 4.6 and earlier models, so a newer model needs a global or multi-region endpoint. If the project ends up on Claude Opus 5.6 (`claude-opus-5-6`), it needs data sharing turned on or zero data retention approved for that model, or requests return a 403 error.